**Q: Our company has set up several plugin marketplaces in Claude Desktop. Do I really have to open each one to hunt for a plugin?**

Not since Claude Desktop v1.21459.0 (2026-07-14), if you're on a third-party (3P) deployment. That release added an All tab to organization plugins, which browses and searches every configured marketplace at once. It also labeled plugins with their source marketplace, so you can tell where each result comes from and filter by marketplace when more than one is configured. To find a plugin without knowing its home, search from the All tab, then use the marketplace label to narrow the list.